Removing a resource from the agent session it was attached to is tracked by the Claude API as a compliance activity, available through `GET /v1/compliance/activities`. The entry states the session the resource belonged to, in a `session_id` such as "session_01HX...", along with the removed resource's own `resource_id`, such as "resource_01HX...". This event is different from deleting the session itself, which is `platform_agent_session_deleted`. Removal of a resource uses the word "deleted" in its type name: `platform_agent_session_resource_deleted`.